**Q: Output consistency with Claude is all about formats like JSON and XML, right? Our language-practice app has a café waiter persona, so I figured none of that advice applies.**

Formats are only part of it. Keeping Claude in character is also one of the prompting techniques for more consistent output, alongside specifying a format, constraining with examples, retrieval and prompt chaining. It applies to role-based applications, meaning products in which Claude plays a defined role, such as your waiter.

In these applications, a consistent character takes deliberate prompting. Two steps are involved. First, define the waiter's role and personality in the system prompt, with plenty of detail. Second, list common scenarios in your prompts along with the responses you expect, so that Claude can handle varied situations without breaking character.